Word comes down to the team behind a car-rental company's support assistant that Claude traffic will move to Microsoft's cloud platform next quarter. The service is written in Rust. One engineer estimates a week to hand-write a request layer for the new platform.

That layer already exists. The Anthropic Rust SDK has a client for each cloud platform, and Microsoft Foundry is one of them. The client is optional and comes from a Cargo feature, a named switch that adds part of the crate to a build. For Microsoft Foundry the feature is `foundry`:

```bash
cargo add anthropic --features foundry
```

After turning it on, the team imports the module of the same name, `foundry`, from `anthropic::platforms`. Their plan should note that the Rust SDK is in beta and that minor releases before version 1.0 can include breaking changes.